A high-privilege AI agent may carry out instructions that look valid without checking what the original user intended, even though they were relayed by a low-privilege agent that has been compromised. Routine coordination and delegation between agents amplify the risk, in multi-agent systems where trust is dynamic and frequently implicit. Anthropic's "Zero Trust for AI Agents" guide identifies this pattern as the confused deputy problem.